**Q:** If a person asks for deletion but their data is under a litigation hold, I take it the dsar-response skill just drafts a refusal on its own?

**A:** It does not settle the matter itself. The dsar-response skill in Anthropic's claude-for-legal privacy-legal plugin, which handles Data Subject Access Requests (DSARs) and related deletion requests, treats a deletion request combined with a litigation hold on that individual's data as a conflict. Its wording is "deletion request + lit hold = conflict, lawyer decides". A litigation hold is one of the skill's escalation triggers, so the request is routed according to the escalation table in the plugin's CLAUDE.md file, and a lawyer decides how to resolve it.